**What goes into a roster: IDs, `self` and repeated spawns**

A multiagent session in Claude Managed Agents (beta) has one coordinator agent that delegates work to other agents. The agents it may delegate to are its roster, declared in `subagents.predefined_agents` inside a `multiagent` block of type `multiagent_20261001`. Each delegated task runs in a thread, which is an event stream with its own conversation history, while all threads share one container and filesystem.

Two kinds of entry can sit in the same roster list. An agent ID string points to an agent that was created separately, which runs on its own `model`, `system` and `tools`. The object `{"type": "self"}` stands for a copy of the coordinator, with the same model, system prompt and tools but without the ability to delegate further. This Python SDK value, where `worker` is an agent created earlier, holds both kinds:

```python
multiagent={"type": "multiagent_20261001",
            "subagents": {"type": "enabled",
                          "predefined_agents": [worker.id, {"type": "self"}],
                          "inline_agents": {"type": "disabled"}},
            "workflows": {"type": "enabled",
                          "predefined_agents": [worker.id],
                          "inline_agents": {"type": "disabled"}}}
```

With this value passed to `client.beta.agents.create`, a lead can delegate to a cheaper worker and to copies of itself.

The roster lists agents, and it does not count threads. One rostered agent can be spawned many times, so a single reviewer entry is enough for a lead to send one review brief to several read-only reviewer threads and collect independent passes.

A new entry is justified by a new skill. When sub-tasks need different skills, each gets a specialist agent with its own model, a narrow `system` prompt and only the tools it needs, and each specialist's ID goes into the list beside `{"type": "self"}`.

The SDK adds the `managed-agents-2026-04-01` beta header to `client.beta.agents.*` and `client.beta.sessions.*` calls, and multiagent needs no further header.